**Q: I set `multiSelect: true` on every AskUserQuestion prompt since more flexibility can't hurt. Good habit?**

No, it depends on whether the options can be combined. According to the interactive-commands reference in the plugin-dev plugin's command-development skill, `multiSelect: true`, which lets the user of a Claude Code slash command pick several options, fits when any combination might be wanted:

```markdown
Question: "Which features do you want to enable?"
multiSelect: true
Options:
  - Logging
  - Metrics
  - Alerts
  - Backups
```

It is wrong when only one choice can apply. The reference's bad example is this one:

```markdown
Question: "Which database engine?"
multiSelect: true  // ❌ Should be single-select
```

Only one database engine can be used, so that question should be single-select.